**"Open the list and add milk" does only half the job**

A single message asking Claude to open a shopping list MCP App and also add milk can render the list without adding anything, even though nothing throws an exception. Splitting the request fixes it: one message names the connector and asks Claude to open the app, and a second message asks for the milk. The cause is delivery timing. For the first view (rendered app UI) in a conversation, its app tools, such as `add_item`, arrive with the user's next message.